A QA engineer at a furniture retailer tests a question-answering bot by comparing its replies with reference answers character by character. Nearly every reply fails, because the bot rephrases things or adds a helpful sentence. Using a model as judge addresses this, as shown in the Claude Cookbook's guide to retrieval augmented generation (RAG) from July 2, 2024.

In that guide's recorded run, Claude 3.5 Sonnet acted as judge and graded on substance. It marked a Generated Answer correct when it carried the same key information as the reference Correct Answer, even if the phrasing differed or extra detail appeared that did not contradict the reference. One answer on temperature elaborated on what higher and lower values do and still passed. The engineer can replace string matching with such a judge, expecting different scores on current models.